**Q: New to MCP here. What JSON do I actually send to ask a server what it supports?**

Send a `DiscoverRequest`. In the Model Context Protocol (MCP) 2026-07-28 specification, it is a JSON-RPC request made of four members: `jsonrpc` fixed to `"2.0"`, an `id` for the request, `method` set to `"server/discover"`, and `params` of type `RequestParams`. The specification illustrates it like this:

```json
{
  "jsonrpc": "2.0",
  "id": "discover-1",
  "method": "server/discover",
  "params": {
    "_meta": {
      "io.modelcontextprotocol/protocolVersion": "2026-07-28",
      "io.modelcontextprotocol/clientInfo": {
        "name": "ExampleClient",
        "version": "1.0.0"
      },
      "io.modelcontextprotocol/clientCapabilities": {}
    }
  }
}
```

Here `params` holds a `_meta` object with three namespaced keys: the protocol version, the client's name and version, and the client's capabilities, which are empty in this example.